The hookify plugin in anthropics/claude-plugins-official includes complete example rules, and its writing-hookify-rules skill points to them in the `${CLAUDE_PLUGIN_ROOT}/examples/` directory. Three files are listed:

- `dangerous-rm.local.md` blocks dangerous rm commands.
- `console-log-warning.local.md` warns about console.log.
- `sensitive-files-warning.local.md` warns about editing .env files.

A hookify rule is a markdown file with YAML frontmatter that defines a pattern to watch for and a message to show when it matches.